**Trying the Claude Code base action on a local machine**

To test the base action of anthropics/claude-code-action locally, a developer needs the `ANTHROPIC_API_KEY` environment variable, which the project's CLAUDE.md lists as a requirement. GitHub Actions workflows are run on the local machine with a tool named `act`. The setup for this kind of testing is automated by a script, invoked as:

```bash
./test-local.sh
```